**Paths the Claude Code install writes on macOS and Linux**

| Path | Contents |
| :- | :- |
| `~/.claude/downloads/` | The binary that the install command downloads |
| `~/.local/bin/` | The `claude` launcher |
| `~/.local/share/claude/` | Each downloaded version |
| `~/.local/state/claude/` | Lock files |
| `~/.cache/claude/` | Staged downloads |
| `~/.claude.json` | The global config file, which records the install method |
| Shell startup files, such as `~/.zshrc` | A `PATH` line |

Claude Code's installer writes that `PATH` line in the case where it prints `Added to PATH`. Some of these locations move if you set `XDG_DATA_HOME`, `XDG_STATE_HOME`, `XDG_CACHE_HOME` or `CLAUDE_CONFIG_DIR` in your shell.